# How to connect an authorization server to Claude Tag

These steps register an OAuth 2.0 authorization server that you run, so that Claude can trade its identity token for your access tokens. You need to be an organization Owner or an admin with full Claude Tag management permission, and the server should already be configured.

1. On the **Federated agent access** page, under **Claude Tag** in admin settings, go to **Authorization servers** and click **Connect an authorization server**.
2. Put the full `https://` address in **Token endpoint**, for example `https://auth.example.com/oauth2/token`.
3. Fill **Issuer URL** with the `iss` value that your server uses, such as `https://auth.example.com`. It must be an HTTPS URL on the token endpoint's host, and it becomes the identity token's audience. Leave it empty only if your server requires the token endpoint URL as the audience. The card's **Audience** row shows which value will be sent.
4. Select **This authorization server checks that each token's subject belongs to your organization**, which enables **Register server**. A server that doesn't make this check must not be connected.
5. Click **Register server**. The audience is recorded as a gateway, with the console's connection check marked **Skipped**.
6. Optionally set **Resource**, an absolute URI for the API that the token is scoped to (`https://api.example.com`), and **Scope**, a space-separated list.
7. Add the hosts that Claude may call, such as `api.example.com`, in **Allowed API hosts**. A wildcard as the leftmost label matches any subdomain.
8. Pick or create a bundle in **Access bundle**, then click **Connect server**.

The result is a connection in that bundle, and it applies wherever the bundle applies. Agent Proxy, which performs the exchange outside Claude's sandbox, adds the access token as an `Authorization: Bearer` header on Claude's requests to the **Allowed hosts**. Each token endpoint can be connected once per organization, in one bundle.